`max_tokens=16000` is the limit set in the example on-demand compaction call for `claude-opus-5-6`. On-demand compaction is a Claude API beta (header `compact-2026-09-04`) that returns a conversation summary, and its `max_tokens` bounds the whole call, thinking included. A call that reaches the limit returns no summary, so the value needs room for a long one.

```python
response = client.beta.messages.create(
    model="claude-opus-5-6",
    max_tokens=16000,
    betas=["compact-2026-09-04"],
    messages=history,
    compaction={"type": "summarize"},
)
```

In this Python SDK call, `client` is `anthropic.Anthropic()` and `history` is the list of messages to summarize.